**Beginner question: people keep saying a thinking block has a "prefix." I took that to mean the first few tokens of the block. Is that right?**

No, the prefix is outside the block. On Claude Platform, a thinking block's prefix is everything that preceded it in the request: `system`, `tools`, and every earlier message. For thinking produced after your third message, the prefix is the system prompt, the tool definitions, and all messages up to that point.

Models with preserved thinking, such as Claude Fable 5.2 and Claude Haiku 5.5, run a prefix check that compares this content when you send the block back. The reason is that each block's reasoning is about exactly what came before it. If that content changes afterward, the block becomes invalid.